A principal investigator, Dr. Okafor, is deciding whether his students should try Claude on their expression data. His question is practical: does a session end with only a chat reply, or with material the lab can bring to a meeting?

Claude Academy's genomic data analysis example, which compared adult and pediatric liver parenchymal cells, gives a concrete answer. In that example Claude generated five files:

- a heatmap of the top 50 genes from each group
- a pathway enrichment comparison
- a detailed summary of gene statistics
- a full pathway analysis with complete pathway details
- a pathway summary table with summary statistics

Those files came from a prompt that asked for a review of differentially expressed genes, a heatmap, and enriched pathways. His students can upload their own CSV or TSV results and make a similar request.